A developer might start a task in a terminal, look over changes in a graphical app, and then continue inside an editor, all on one project. Mixing like this is supported because a single engine sits beneath every Claude Code surface (CLI, Desktop, VS Code, JetBrains, web, and mobile), with each one tuned for its own working style. When the sessions are local and run in the CLI, Desktop, or an IDE extension, they draw on identical settings, `CLAUDE.md`, and `.mcp.json` files.